An Owner cut off outside network access for the commands Claude runs in Cowork, and two reports followed. A marketer says Claude still searches the web and uses connectors. A data analyst says code that Claude runs in ordinary chat is now restricted too.

Both reports match the scope of the **Allow network egress** toggle, found under **Code execution** in **Organization settings > Capabilities**. The toggle covers the virtual machine (VM) where Cowork (local mode) in Claude Desktop runs shell commands, and it also applies to code execution in chat. Web search and connectors don't go through the VM, so the toggle doesn't limit them.

Web search has its own control on the same page: the **Web search** toggle under **Data sources**, which turns it off for the whole organization in chat and Cowork.